A financial journalist moving into stock analysis has one morning to get oriented on a listed logistics company and wants an order in which to read things.

Step 1, Initial Data Collection, of the company research workflow in Anthropic's initiating-coverage skill (GitHub repository anthropics/financial-services) sets a sequence of four parts. It starts with the company website: the About pages, product pages, customer case studies and any key metrics mentioned. If the company is public, it then downloads the latest 10-K from SEC EDGAR, the most recent 10-Q and the latest DEF 14A (the proxy statement), noting filing dates.

Earnings materials come third: the latest earnings transcript, the most recent investor presentation and press releases from the last 12 months. The last part records basic facts, namely founding date and story, headquarters location, employee count, products and services, and key customers.